Suppose your network filters traffic by IP address and you are deploying MCP tunnels in Claude Enterprise. The tunnel stack's connections to Anthropic leave your network on TCP port 443, so an outbound rule must permit them. The destination ranges to put in that rule are the ones marked inbound on Anthropic's IP addresses page.